When a session fails to connect, a car-rental booking agent passes the raw exception back as the tool's error message, and that exception quotes the full session address from the hosted browser provider. The team has also switched on the provider's session replay. The agent uses the beta browser toolset in the Claude Python SDK with `claude-sonnet-5-6`.

The error path needs fixing. A session's connection URL can contain a key, so both that URL and the provider's API key must stay out of logs, tool results, and error text. The replay deserves a look as well. If the provider records sessions, the recording is another copy of everything Claude saw and typed, and the provider's retention terms govern it. Both points apply equally to an agent written with the TypeScript SDK.